The bulk-edit-attributes skill belongs to Bulk Edit Listings for Etsy, a plugin in the Claude marketplace. It sets the category, colour, occasion or holiday on many Etsy listings at once, and it works with a preview and an approval step. The skill is meant for cases where a seller wants to fill in these attributes in bulk or move listings to another category.